Five matching log lines in total indicate a good start for the stack in the MCP tunnels quickstart, a research preview feature of Claude Platform that connects Claude to private MCP servers. One of them comes from the proxy container, `mcp-proxy`, concerns the `echo` route and contains `route configured`. The other four come from the `cloudflared` container and contain `Registered tunnel connection`. Read them with `docker compose logs mcp-proxy` and `docker compose logs cloudflared`, retrying after a few seconds when the output is blank.